**Granting `roles/claude.user` to a worker identity**

`roles/claude.user`, granted on the Google Cloud project, bundles all the permissions that an environment worker needs for Claude Managed Agents (beta) self-hosted sandboxes on Claude Models on Google Cloud (Anthropic managed). An environment worker is the process you write to claim sessions and run the agent's tool calls. It authenticates with Google Cloud credentials, and the role goes to the identity behind those credentials. One warning comes with this setup: store the credentials somewhere the agent's tool calls cannot reach them.